**Interview questions on model upgrades in Claude Managed Agents, with strong answers**

*These questions suit a candidate who has operated agents on Claude Managed Agents (beta).*

**"A new Claude model is released. What do you edit, and when does it apply?"**
A strong answer names `model` on the agent definition and says that the next session created picks it up, while noting that some cases stay on the old model. It adds that `max_tokens`, `thinking` and the conversation history are left alone, because the service manages them.

**"What do you do before that edit?"**
Listen for five items: access (can the workspace use the model, are rate limits sufficient, is any data retention requirement met), prompt review against the model's prompting guide, refusal handling, progress updates, and a test on a copy.

**"Describe the test."**
The copy gets the new model, the drafted prompt changes, and the chosen settings and advisor (a second model that the agent consults). Typical tasks run on both agents, and the comparison covers results, cost and latency.

**"Can you skip `effort` and take the default?"**
The update allows it: a default level applies if the new model takes an effort level. The candidate should know that this default might not match the model's default in the Messages API, and should pick the level afresh, starting from the model's recommended one.

**"Your agent has an `inference_geo` pin. What if the update omits it?"**
The pin on where inference runs is lost. If the agent lists other agents with the same pin, the API returns a 400 error instead. Either way, the pin belongs in the update.